A site foreman's reporting app is supposed to post daily progress photos into the crew's Zoom chat. The contractor writing it assumes one permission covers putting a file into chat, but there are two. In the Zoom plugin from Anthropic's knowledge-work-plugins repository, the `granular-scopes.md` reference gives Zoom Team Chat file endpoints different OAuth write scopes for sending and for uploading:

- Send a chat file: `team_chat:write:message_files`
- Upload a chat file: `team_chat:write:files`
- Get file info: `team_chat:read:file`
- Delete a chat file: `team_chat:delete:file`

All four also come in an `:admin` form, such as `team_chat:write:message_files:admin`. The contractor checks which endpoint the app calls and requests the matching scope; if it calls both the send and upload endpoints, it needs both write scopes. Reading and deleting use the singular `file`.